`app.openLink` is the way to open outbound links from an MCP app widget, according to the widget-templates reference of the `build-mcp-app` skill in the mcp-server-dev plugin of anthropics/claude-plugins-official. Here `app` is the widget's instance of the `App` class from `@modelcontextprotocol/ext-apps`. The usual browser routes do not work, because the widget's sandbox blocks both `window.open` and `<a target="_blank">`. The advice appears among the carousel patterns that the reference says tested well.